A data engineer wants an archive of what her agent's tools returned, each stored beside the arguments that produced it. She has been copying these pairs out of printed messages by hand.

In the Python Agent SDK (`claude-agent-sdk`), a `PostToolUse` hook is a callback called after a tool call succeeds, and it receives a `PostToolUseHookInput`. That input carries `tool_name` (the tool that was executed), `tool_input` (the input parameters that were used), `tool_response` (the response from the tool execution) and `tool_use_id` (the unique identifier for this tool use). Her callback can store all four:

```python
archive = {}

def save_result(hook_input):
    archive[hook_input["tool_use_id"]] = (
        hook_input["tool_name"],
        hook_input["tool_input"],
        hook_input["tool_response"],
    )
```

`tool_response` is typed `Any`, so she should check its form before processing it. Failed executions belong to a different event, `PostToolUseFailure`.